**Organization settings > Claude Science**

**Organization settings > Claude Science** is where an Owner on a Team or Enterprise plan decides where members can run code. The settings show up only after Claude Science is set up, and not every organization has them yet.

| Setting | Where code runs | Default |
| - | - | - |
| **Cloud** | Anthropic's cloud | On |
| **Members' computers** | A virtual machine on a member's computer | On for Team; chosen during set-up on Enterprise |
| **Remote Control** | Servers or clusters via remote control | Off |
| **SSH** | Servers or clusters, with shell commands unsandboxed | On |